**Choosing `all`, `include` or `exclude` for a telemetry destination**

A telemetry destination in the Claude API is an OpenTelemetry endpoint registered for an organization, and its `workspaces` parameter decides which of the organization's workspaces it covers. There are three types to pick from.

- Choose `type: "all"` to cover every workspace of the organization. This type doesn't take `workspace_ids`.
- Choose `type: "include"` when only specific workspaces should be covered. The destination covers the listed ones and nothing else.
- Choose `type: "exclude"` when most workspaces should be covered. The destination covers everything except the listed ones.

For `include` and `exclude`, the list goes in `workspace_ids`, an array of workspace IDs of the form `wrkspc_...`. One request can carry up to 100 IDs, and an ID that appears several times is added a single time. When you create the destination with `POST /v1/organizations/telemetry_destinations`, the IDs you send become its list, and omitting `workspace_ids` starts the list empty. If the API refuses even one ID, no destination is created. Archived workspaces can't be added to a list, although an update may keep an archived workspace that is on the list already.

An empty list means opposite things for the two types, which matters when you switch later. An update that changes the type without sending `workspace_ids` starts the new list empty. After such a switch to `include`, the destination covers no workspace until you add one. After such a switch to `exclude`, it covers all of them. Send `workspace_ids` together with the new type if you want neither of those outcomes.